"A customer has no status" is the procedure a platform follows when `programs.efs` (C#, Go: `Programs.Efs`) on an Enterprise Frontier Safeguards (EFS) customer's user profile is empty and the platform didn't remove the eligibility mark. Empty means `null`, which Python and Rust show as `None`, Ruby as `nil`, and Java as `Optional.empty()`. If the platform did remove the mark, the empty value is expected and the procedure isn't needed.